**A pipeline that already removes duplicates and ranks results**

Picture a review system where one step looks for bugs and a later step merges repeated findings, checks them or sorts them by priority. Selection is handled downstream, but the bug-hunting step needs to be told its role. With Claude Sonnet 5 in that first step, the prompt should say outright that filtering is not the task at this point. The task to name is coverage.